# Glossary: image resolution terms for Claude models

**Visual token.** The unit in which Claude processes and bills an image. One visual token is a patch of 28×28 pixels.

**Token count of an image.** Patches across times patches down, each rounded up: `⌈width / 28⌉ × ⌈height / 28⌉`. A 200x200 px icon spans 8 patches each way, which gives 64 visual tokens.

**Maximum native resolution.** Two ceilings that every Claude model has, one on long-edge pixels and one on visual tokens. An image must satisfy both to be processed at its original size.

**Downscaling.** The normal result of exceeding either ceiling. The image shrinks to the largest size the tier allows, its aspect ratio intact, so its token cost has an upper bound. Screenshots and zoom images returned to the computer use and browser use toolsets are the exception: the API rejects oversized ones.

**High-resolution tier.** The tier of Claude 4.7 and later models, allowing a 2,576 px long edge and 4,784 visual tokens per image. It takes effect automatically; no beta header or client-side opt-in is involved.

**Standard tier.** The tier of every other model, Claude Haiku 4.5 among them. Both of its ceilings use the same number: 1,568 px and 1,568 visual tokens. A 2000x1500 px photo is reduced to 1269x952 px (1,564 tokens) here, whereas the high-resolution tier leaves it alone and counts 3,888 tokens.

**Images within both tiers.** Some sizes clear all four ceilings, so the tier makes no difference to them. Examples are 200x200 px (64 tokens), 1000x1000 px (1,296 tokens) and 1092x1092 px (1,521 tokens), none of which is resized.